A platform engineer at a game studio already sends Claude Code metrics and logs to a collector. Now she wants request timelines too, and she has started drafting a second copy of every connection setting for them.

The copy is unnecessary. Claude Code's beta tracing reuses the common OTLP (OpenTelemetry protocol) configuration for endpoint, protocol, headers, and mTLS client certificates. With `OTEL_EXPORTER_OTLP_ENDPOINT`, `OTEL_EXPORTER_OTLP_PROTOCOL`, and `OTEL_EXPORTER_OTLP_HEADERS` already in place next to `CLAUDE_CODE_ENABLE_TELEMETRY=1`, she adds only this:

```bash
export CLAUDE_CODE_ENHANCED_TELEMETRY_BETA=1
export OTEL_TRACES_EXPORTER=otlp
```

One warning applies to studio machines that have managed settings. At startup, Claude Code may remove per-signal credentials and endpoints that a developer set, meaning values that apply to only one signal such as traces. A developer's own traces-only endpoint may therefore not survive on those machines.